**Briefing: the time savings reported for Crunched**

Every figure below comes from Anthropic's case study of Crunched, a Claude-based AI Excel analyst used by investors and advisors.

*Overall savings.* The case study states the general figure in more than one way. Customers reported over 50% time savings on Excel modeling tasks with Claude Sonnet 4.5. A separate statement credits Claude Sonnet 4.5 and Claude Opus 4.5 with up to 50% time savings across Excel modeling tasks for investor and advisor workflows. Anyone citing a figure should keep its qualifier, "over" or "up to", and its model versions.

*Individual workflows.* Some tasks improved far more than the overall figure.

| Task | Before | After |
|---|---|---|
| Financial spreads (Claude Sonnet 4.5) | 8+ hours | 1 hour |
| Company write-ups (Claude Sonnet 4.5) | 8 hours | 20 minutes |
| One real estate investor's deal-specific task | 10 hours | 1 hour |

*The real estate case.* The investor's task combined automated model building with web-based company research, and the case study calls the result a 10x speed improvement. Its headline describes the core workflows of a $100M real estate transaction analysis, including tenant research, valuation model building and analysis error validation, dropping from 10+ hours to 1 hour.

*Integration effort.* On the company's own side, Crunched needed less than a day to implement the Claude integration.